Shopping across several retailer or manufacturer sites usually means jumping back and forth between tabs and trying to remember each product's numbers. One way to skip that work is to have the specs read from every open product page, lined up in matching columns, and written into a single comparison table in Google Docs. The tool that does this is Claude in Chrome, Anthropic's browser extension, which paid plan subscribers can install.